`--health-host 127.0.0.1` restricts the Claude Code self-hosted runner so that it serves `/healthz` and `/metrics` on `127.0.0.1` only. Without the flag, the listener binds to every network interface. The flag requires Claude Code v2.1.341 or later and has no environment variable. The runner executes Claude Code cloud sessions on your hosts in a self-hosted environment, a feature in public beta on Team and Enterprise plans.

```bash
claude self-hosted-runner --environment-secret-file /etc/runner/secret \
  --health-host 127.0.0.1
```